"At least one" is the highest array minimum that the Claude API enforces for a PHP model in structured outputs (Claude replies that conform to a JSON schema). A customer record that must never come back with an empty address list can use it. In the Claude PHP SDK, the argument is `minItems` in the `#[Constrained]` attribute; it is sent in the schema and limited to 0 or 1. `Address` below is a nested class implementing `StructuredOutputModel`, named through `itemClass`.

```php
#[Constrained(itemClass: Address::class, minItems: 1)]
public array $addresses;
```